Google Search Console by Markifact holds the Verified developer tier in the Claude marketplace. The marketplace explains the tier this way: "Verified plugins come from developers whose identity Anthropic has verified." For this plugin, which is used to track rankings, clicks and indexing in Claude, the developer named on the listing is Markifact.